**What setting `workspace_id` does, by credential**

For nearly every credential that allows it, the `workspace_id` argument of the Anthropic Terraform provider only verifies. The credential already determines a workspace, the provider compares it with the argument, and a difference ends the run with an error.

```hcl
provider "anthropic" {
  organization_id = "00000000-0000-0000-0000-000000000000"
  workspace_id    = "wrkspc_00000000000000000000000"
}
```

One credential type behaves differently: a personal or service account key scoped to the organization acts in whichever workspace the argument names. That case has its own failure, because the provider errors when the key can't use the named workspace.